Before testing a Claude Code plugin's behavior, confirm two things. First, the plugin must be recognizable as one, meaning a directory whose manifest is `plugin.json` or `.claude-plugin/plugin.json`, or else a skills-directory plugin. Second, `claude --version` must report v2.1.269 or newer; if it reports something older, `claude update` upgrades the installation. Both are requirements for running `claude plugin eval`, the command that scores a plugin against test cases.